**Compliance API Activity Feed: account activities**

The Compliance API Activity Feed changed on November 13, 2026 in how it handles activities that belong to a member's account. These include sign-outs, account deletions, and sign-ins by email link or social login. The feed records them only when the member's email address is on a domain that the parent organization has verified, where previously it recorded them for every member. Activities recorded before the change stay in the feed, and SSO sign-ins are recorded as before.